An accounts payable supervisor at a furniture manufacturer must demonstrate that the company buys only what was approved, pays real suppliers and does not pay the same bill twice. She asks what a tester would look at.

The Procure to Pay template in the `sox-testing` skill answers her. The skill belongs to the finance plugin in Anthropic's knowledge-work-plugins repository and tells Claude to provide these five test steps for procurement and AP controls:

1. Verify purchase order approval and authorization limits.
2. Confirm the three-way match (PO, receipt, invoice).
3. Test vendor master data change controls.
4. Verify payment approval and segregation of duties.
5. Test duplicate payment prevention controls.

The control area can be written as `procure-to-pay` or `p2p`:

```
/sox p2p 2024-H2
```

Qualified financial professionals should review the workpapers before use in audit documentation, since the skill does not provide audit or legal advice.